# Decision Guide: Access and Scope for a Claude Code Discord Bot

The Discord plugin for Claude Code leaves a few choices about who can reach the bot and where.

**Which access policy?** The plugin defaults to `pairing`, in which a DM to the bot draws a pairing code in reply. Its purpose is capturing IDs. After you have paired, choose `allowlist` so that strangers don't get pairing-code replies. Run `/discord:access policy allowlist`, or ask Claude to do it.

**DMs only, or guild channels too?** Either way the bot has to be invited to a server, because Discord doesn't allow DMing a bot without a shared one. The invite comes from OAuth2 → URL Generator, with the `bot` scope and the Guild Install integration type. DM-only use technically requires zero bot permissions. Enabling View Channels, Send Messages, Send Messages in Threads, Read Message History, Attach Files and Add Reactions at invite time saves a trip back if guild channels are wanted later. Guild channels are opt-in per channel ID.

**Where do the IDs come from?** They are Discord snowflakes, which are numeric. Enable Developer Mode, then right-click → Copy ID.

**One bot or several?** To run multiple bots on one machine, each with its own token and a separate allowlist, point `DISCORD_STATE_DIR` at a different directory per instance.

**One user or a group?** The default pairing flow is for a single-user DM bot. For groups and multi-user setups, consult the plugin's ACCESS.md, which also covers DM policies, guild channels, mention detection, delivery config, skill commands and the `access.json` schema.